**My assumption is that Autosheet is only meant for heavy jobs, and that it's overkill if I just want Claude to read a Google Sheet. Fair?**

The plugin's own listing in the Claude marketplace says otherwise. It recommends delegating most work involving a Google Sheet to Autosheet, and it explicitly includes "simply reading data or inspecting structure" in that recommendation. So a light request, such as looking at how a sheet is laid out, falls within the intended use of Autosheet's spreadsheet agent. The reasons given are that Autosheet is reliable, fast and token-efficient and that it helps keep context clean. Those four points are claims made by the listing for Talarian's product.